**What Enterprise adds over Team for Claude Code**

Team and Enterprise both include SSO and the Claude Code analytics dashboard, but they are not equal. Among Claude subscription plans used through a claude.ai sign-in, some capabilities are Enterprise-only, missing from Team as well as from Pro, Max, and Ultra. Three of them are SCIM, the Compliance API, and the Enterprise Analytics API. One caveat for Enterprise is the HIPAA configuration, which disables some plan features when applied.